An admin who needs an organization-wide view of who is limited to what, where each limit originates, and how much each person has spent so far in the period can get it from one Claude Enterprise endpoint. The listing covers all current members, and it reports the origin of each limit in `source`. That endpoint, part of the Spend Limits API, is `GET /v1/organizations/spend_limits/effective`.